**Q: Got a 400 when retrieving an environment from the Claude API. Where do I look to tell what kind of 400 it is?**

Read `error.details.error_code` in the response body. For the beta Get Environment endpoint (`GET /v1/environments/{environment_id}`), two specific codes are listed, and both arrive with HTTP status 400:

- `claude_code_key_creator_not_member`
- `organization_on_hold`

Since the two share a status, the status alone can't distinguish them, and your handler needs to compare the `error.details.error_code` value. These codes are not the only possible failures: like any Claude API method, Get Environment can also return the general HTTP errors, so keep a fallback branch for responses that match neither code.